**Our Agent Skill is approved. How do I get it to everyone in the workspace, and is there anything to record afterward?**

Upload it through the Skills API (`/v1/skills`), which is how you deploy an Agent Skill for workspace-wide access. Skills uploaded this way are available to all members of the workspace. Sharing works differently on Claude Models on Google Cloud (Anthropic managed).

After the upload, add the Skill to your internal registry, a catalog that your organization maintains itself. At deployment, record three things:

- **Purpose:** the workflow that the Skill supports
- **Owner:** the team or person responsible for maintaining it
- **Version:** the version currently deployed